**If I sign out of Claude Code inside a container, that only affects the container, right? I mount `.credentials.json` from my host.**

No, not with that mount. Claude Code 2.1.348 changed signing out in a container that mounts `.credentials.json` so that it also signs out the host and erases the host's saved plugin secrets.

Signing out in VS Code also does more in that release: it turns off Remote Control in open chats. After you sign in again, run `/remote-control` to turn Remote Control back on.